Exporting two values in the shell lets the Anthropic SDK clients for Claude Platform on AWS find their workspace and region on their own. One value is the workspace ID, which begins with `wrkspc_`. The other is the AWS region of that same workspace. For a workspace `wrkspc_01AbCdEf23GhIj` in `us-west-2`, they go into `ANTHROPIC_AWS_WORKSPACE_ID` and `AWS_REGION`:

```bash
export ANTHROPIC_AWS_WORKSPACE_ID='wrkspc_01AbCdEf23GhIj'
export AWS_REGION='us-west-2'
```